`asyncio.shield(task)` protects a running work item in a Python webhook handler for self-hosted Claude Managed Agents workers (beta). The handler starts its queue-draining coroutine, here `run_queued_work()`, with `asyncio.create_task` and awaits the task through the shield. A dropped or timed-out webhook delivery then leaves the item running. The example handler responds 503 "shutting down" on `asyncio.CancelledError` and 200 "ok" once the work completes.

```python
task = asyncio.create_task(run_queued_work())
try:
    await asyncio.shield(task)
except asyncio.CancelledError:
    return {"status": "shutting down"}, 503
return {"status": "ok"}, 200
```